**Worked example: tracking a pull-request migration with Project Artifact**

Suppose an engineer is leading a migration that is delivered as a series of GitHub pull requests (PRs). Migrations are among the efforts that the Project Artifact plugin is designed for, alongside launches, research efforts, and any initiative with multiple workstreams tracked over time.

She begins by running the plugin's command with a project name:

```
/project-artifact my-project
```

She points it at the repos, docs, and trackers for the migration. The plugin gathers context, builds a self-contained HTML status page, and publishes it as a private artifact on claude.ai.

Since the project is driven by PRs, the plugin sequences them automatically so that the page shows their dependency order. Using the gh CLI, GitHub's command-line tool, it pulls the live status of the PRs, the results of their continuous integration (CI) checks, and any review threads that remain unresolved. Status pills, short labels reading done, now, next, or warn, let her see progress at a glance.

A few days later several PRs have changed, so she asks for a refresh. The artifact is backed by a per-project config stored on her machine. On refresh the plugin re-gathers live state, redeploys to the same URL, and reports only what changed since the last render. Teammates with whom she shared the page see the latest status at that one stable link.